Because bubblewrap binds concrete paths, a write rule containing wildcards mostly does not work on Linux in Anthropic Sandbox Runtime (srt). A glob in `allowWrite` or `denyWrite` is skipped, with two exceptions: a trailing `/**` is simply removed, and an entry that also names an existing path is applied as that path. This entry therefore means `src`:

```json
{
  "filesystem": {
    "allowWrite": ["src/**"]
  }
}
```

On macOS, srt's glob support is broader.